Strings like `oauth_conditional_access` and `directory_sync_enabled` tell a reader of Security posture events which security control an attestation change concerns. They are opaque identifiers, and an unfamiliar one should be passed through as received. Whether the control is automatic, manual, or information-only goes unrecorded in the event. The identifier sits in the `control` field of `org_security_control_attestation_updated` activities in the Activity Feed of Anthropic's Compliance API.